"Sleep for five minutes, then go live" is how a parking app's script handles the wait after pointing a Claude workspace at its own Amazon S3 bucket. A fixed timer from the moment of the request confirms nothing.

For customer-owned storage in Enterprise Frontier Safeguards (EFS, in beta), the signal is in the bucket. New objects arriving under `slab/` or `safeguards-data/slab/` confirm that the attach has taken effect. The first object starts a further wait: for 10 minutes after it arrives, keep sending only test requests with no sensitive data, as in the time before it. Anthropic's servers don't all pick up the change at once.

A shared bucket is the exception. If another workspace already sends data there, new objects don't confirm this attach, and the developer should ask the Anthropic account team before sending real traffic.